**Q: How big is the Rowan team at Rocket Money? With all those subagents I'd guess it takes fifty-plus engineers.**

It's considerably smaller. The group behind Rowan, Rocket Money's financial agent, is about 23 people, and 10 of them are engineers. They write the code with Claude Code, using primarily Opus, with Fable in the mix as well. The team's development velocity, reflected in monthly commits growing from 11 in December 2025 to 128 in July 2026, is what lets a group of that size own and improve many specialized subagents at once. It has also given them capacity to expand what Rowan can do.